Roughly 90% off the Opus baseline, at about $0.0188 per task (around $188 per 10,000 tasks), was the saving one claims-agent design achieved in a Claude Cookbook saved run published August 9, 2026. It took 120 Claude API requests to work through ten insurance claims. Accuracy stopped at 9/10 in two trials out of two, because one routine claim was denied on both occasions even though all the escalation cases came out right. The design behind those numbers, with cheap fact-gatherers feeding one decider, is labeled "haiku subagents + sonnet decide" in the cost optimization guide.